A fantasy-football advisor built in Python follows an old blog tutorial in which the SDK itself shrinks long conversations on the developer's machine. The developer installs a current `anthropic` package and can't find the setting that the tutorial uses.

That setting was the client-side compaction option of the Claude SDK tool runner (beta), the helper that runs the tool-calling loop. It is gone from Python SDK 1.0.0, and from the TypeScript and Ruby releases that send API version `2026-10-21`.

The runner still supports compaction in two ways. Server-side compaction uses the beta `compact-2026-01-12` with a `compact_20260112` edit in `context_management`. On-demand compaction uses `compact_before_next_turn()` (`anthropic` 1.7.0 and later) or `compactBeforeNextTurn()` (`@anthropic-ai/sdk` 0.127.0 and later) with the beta `compact-2026-09-04`; its models and platforms are listed under Availability at `https://platform.claude.com/docs/en/build-with-claude/compaction-on-demand`.